**Q: Claude Code telemetry: any attribute for plan or seat type?**

Yes. Claude Code 2.1.317, released November 3, 2026, added four attributes to its OTel (OpenTelemetry) data:

- `anthropic.plan`
- `anthropic.seat_type`
- `anthropic.provider`
- `anthropic.custom_base_url`

They were added to all three kinds of OTel data: metrics, events and spans. For your question, `anthropic.plan` and `anthropic.seat_type` are the two to filter or group on, while `anthropic.provider` and `anthropic.custom_base_url` came in the same release. Since the attributes arrived in 2.1.317, have developers run `claude --version` if their telemetry doesn't carry them.